A logistics company is adding Claude to its shipment-tracking system through Claude Platform on AWS, the offering in which Anthropic runs the Claude API and customers reach it from their AWS account. The cloud engineer has started writing permission documents by hand for each role and wonders whether ready-made ones exist.

They do. AWS provides five managed IAM policies for common access patterns on this platform:

- `AnthropicFullAccess`
- `AnthropicReadOnlyAccess`
- `AnthropicInferenceAccess`
- `AnthropicLimitedAccess`
- `AnthropicSelfHostedEnvironmentAccess`

IAM is the AWS system that grants or denies access, and here it controls specific API actions on specific workspaces. The engineer should compare the actions that each of the five policies grants with what each role needs. Where none fits, a custom policy in standard IAM syntax still works, with actions named `aws-external-anthropic:<Action>`, such as `aws-external-anthropic:CreateInference`.